**Merging stdin and flags in the `ant` CLI**

Body-and-flag merging is what Anthropic's `ant` CLI for the Claude API does when a request has both a stdin body and flags. For a top-level scalar or array field set in both places, the flag wins. With arrays, the flag replaces the stdin array entirely and does not append to it.

```sh
ant beta:agents create --name "Researcher" <<'YAML'
name: Research Agent
model: claude-opus-5-6
YAML
```

This Managed Agent (beta) gets the name `Researcher`, because `--name` overrides `name` in the body, while `model` comes from stdin.